**The `vN/` directory over a round's lifetime**

`vN/` is the per-round directory in `/claude-api hillclimb`, the loop that iterates on a Claude-powered app against a fixed eval. Its files come into play at different moments:

- `change.*` is written by the main session before the runner launches.
- `progress.txt` mirrors the runner's progress line while the eval executes.
- `results.jsonl` is checked afterward for N×R rows (cases times repetitions).
- `summary.json` is checked afterward to confirm that it exists.